The `update-user-attrs` command of the `claude-for-msft-365-install` plugin uses Microsoft Graph's `/beta/` endpoint to dump every extension attribute on an Entra user. This works without knowing the exact key names. It sends a GET to `https://graph.microsoft.com/beta/users/<upn>` and pipes the result through `jq`, keeping only entries whose key starts with "extension":

```bash
az rest --method GET --uri "https://graph.microsoft.com/beta/users/<upn>" | jq 'to_entries | map(select(.key | startswith("extension"))) | from_entries'
```